Setting up a team, opening an incident channel, investigating a problem, reporting status while it is live, writing it up afterwards and handing over the rotation are six separate oncall jobs. In Anthropic's claude-tag-plugins repository on GitHub, each job has its own skill: in that order, `oncall-init`, `incident-init`, `incident-investigate`, `incident-sitrep`, `incident-postmortem` and `oncall-handoff`. All six come from a single plugin for @Claude in Slack, named claude-tag-oncall.